**Is the message lost when a session refuses to open?**

Lars, a technical writer, typed a long reply to a stopped Claude Code background session in agent view, the research-preview screen opened with `claude agents`. Claude Code refused, because another Claude Code process on his machine had the saved conversation open. He started pasting the text into a notes file so he could resend it later.

For an ordinary reply, the copy isn't needed. Claude Code saves a reply typed with the refused attempt and sends it the next time the session starts. Once Lars exits the other process or lets it finish and opens the session again, his message goes through.

The exception is a reply prefixed with `!` or `/`. Claude Code doesn't save those, so he would have to enter such a reply again himself.